**Five payroll shortcuts compared with the payroll-prep skill's instructions**

The Books Sync reference of the payroll-prep skill, in Anthropic's small-business plugin (GitHub repository anthropics/knowledge-work-plugins), guides Claude in posting payroll to the ledger. The table sets five shortcuts beside what the skill prescribes and the reason it gives.

| Shortcut | What the skill prescribes | Its reason |
|---|---|---|
| Post the proposed run early | Sync after the run is submitted, never before | The proposal differs from the actual run whenever the owner edited a line at the last step, and the entry will not reconcile to the bank |
| Plug an imbalance to a suspense account | Say that the entry does not balance, and stop | An imbalance means the input figures contain an error, and a forced balance hides it permanently |
| Guess a burden rate for job costing | Do not invent one | A made-up 22% loading makes every job margin wrong in the same invisible direction |
| Leave hours with no job out of view | Put them visibly in unallocated labor | The owner can see how much is drifting there, and a large bucket is itself worth reporting |
| Add month-end accruals by default | Ask once whether the owner accrues, and remember the answer | Most small businesses do not, and accruals added to books that never had them make the year harder to close |

A suspense account is a holding account for an unexplained difference. A burden rate is a loading applied to raw wages when labor is costed to jobs. Accruals do have a place when the owner uses them: for an owner who accrues wages at month end, the part of the pay period worked in the prior month receives an accrual entry and a reversal.